**Q: If the geometry estimate was read from Rev 2 but the intake form line asks for Rev 3, my understanding is that claude-for-manufacturing won't price it at all. Is that correct?**

Yes. The plugin's geometry estimate contract has a header field, `drawing_revision_priced_to`, holding the revision every feature was read from. The `quote-build` skill compares it with the `revision` on the intake form line. When the two differ, `quote-build` blocks, because the estimate was built to another revision. In your case an estimate carrying `drawing_revision_priced_to: "2"` would not match a line at revision 3. The work returns to `rfq-to-quote` step 7, the design step that emits the geometry estimate.